**Picking up a trail guide where it stopped**

A hiking-guidebook app keeps each book in a Claude API message thread. When a long chapter pauses partway, the developer resends the system prompt, the tool list and a note asking for the rest.

With Resumable Messages, a beta feature, the paused turn continues through a much smaller request. Point `thread` at the latest paused response, pass the resumption token, send an empty `messages` array, and leave out `system` and `tools`. The request still sets `model` and `max_tokens`:

```json
{
  "model": "claude-opus-5-6",
  "max_tokens": 32768,
  "messages": [],
  "thread": { "type": "continue", "previous_message_id": "msg_01XFDUDYJgAACzvnptvVoYEL" },
  "resumption": { "type": "enabled", "token": "Er0BCkYIBxgC..." }
}
```

If the chapter has paused more than once, `previous_message_id` names the most recent paused response. This request, like every other one on the thread, carries the `message-threads-2026-08-12` and `resumption-2026-10-08` beta headers.